Whether a worksheet answer gets handwriting lines depends on the kind of answer and the grade. Only full-sentence answers qualify. For K–5 the lines are the default, and from grade 6 onward they appear if the teacher requests them. Math work happens in open, unlined space, except that a math task calling for a written response is treated like any other under these line rules. Spacing between lines stays even. Claude follows this guidance under the `k12-lesson-differentiation` skill, which is included with Claude for Teachers.